**Glossary: terms for background compaction on Claude Platform**

**Compaction request.** A Messages API call that asks Claude, on demand, for a summary of the messages it carries. It uses the beta header `compact-2026-09-04`.

**Compaction block.** The summary that a successful compaction request returns. Success is signaled by a `stop_reason` of `"compaction"`.

**Compaction loop.** The regular pattern, in which the application sends the compaction request, waits for the response, and only then resumes the conversation from the summary.

**Background compaction (async compaction).** A beta variation that moves the compaction request off the conversation's path, so turns continue on the full history while Claude is summarizing. It differs from the loop in two respects only: the request runs alongside the conversation, and the swap is deferred until the block arrives. The request, the returned block, the way a conversation continues from the summary, and the handling of a missing summary or an error are all identical to the loop.

**Swap.** The edit that removes the messages the request held from the front of the history and puts the returned message in their place.

**Pending request.** A background compaction request that has been neither swapped in nor counted as failed. An application keeps at most one, and it starts another only after the pending one is resolved.

**Append-only history.** The rule for the history while a request is pending. New turns go on the end, and messages already present are not edited.

**Failure.** A response with any `stop_reason` other than `"compaction"` counts as a failure, because no summary was produced. The application keeps the full history. Since nothing is pending any more, it may then send a new compaction request.